Who uses Claude at your company, and where does customer traffic run? If you don't serve Claude to customers, use the standard setup for Enterprise Frontier Safeguards (EFS, a beta) on Claude Platform. If your customers' requests run on a different platform, look at EFS availability first. If you already offer EFS to customers and want your employees covered as well, the path is a separate staff organization, known as the internal organization.